**Who sees what in organization-wide search**

Two colleagues can run the same company-wide search in Claude and get different results, because each person's own permissions in each tool decide what comes back. They would see the same accessible content, however, from a custom connector configured with a shared credential like an API key, since all users get what the credential itself can reach. This rule and its exception apply to the project an admin sets up under the name "Ask [Your Company Name]".